**A conversation about an overgrown Claude agent prompt**

Two engineers are planning an eval-driven cost reduction for an agent built on the Claude API.

*Ines:* The system prompt has grown for months. I want to cut the longest paragraphs first.

*Tomas:* Length is probably the wrong target. Cost tracks the extra actions a prompt sets off. In one measured breakdown, one more tool round added about a third of the per-case cost, and inert text was nearly free.

*Ines:* Nearly free under any conditions?

*Tomas:* Only when it was cached, so we check cache health first.

*Ines:* Which lines would worry you?

*Tomas:* Short ones that order more work. On measured evals, "be maximally thorough" added 39% per case from tool calls nobody needed. "Verify twice" added 48% from duplicate lookups and re-deliberation. Together they cost roughly double what every other measured cost-adding pattern did combined.

*Ines:* We also have scaffold rules about plan files and reasoning blocks. How do we know which ones are followed?

*Tomas:* We take an engagement census before touching them. For each instruction, we identify the artifact it demands and count it in the transcripts we already have: plan-file writes, forced reasoning blocks, capped or repeated reads, per-edit suite runs, narration phrases. We subtract the prompt's own mentions of each marker.

*Ines:* I suppose the model either follows the scaffold or ignores it.

*Tomas:* Expect some of each. One measured census found zero engagement everywhere for a forced-reasoning ritual, but the plan-file instruction was engaged in 17 of 20 runs.

*Ines:* So our numbers could differ.

*Tomas:* They could, which is why we count on our own transcripts and score on our own eval.